**My orchestrator blocks while each subagent runs. Is that the right design for Claude Fable 5.1?**

*I built a coding agent where Claude Fable 5.1 hands tasks to subagents. I assumed the lead had to pause until each helper finished, since that seemed safest.*

Blocking isn't required, and for Claude Fable 5.1 it's the pattern to avoid. The lead agent, meaning the model instance that delegates work, should be free to keep going while its subagents run. A harness that halts the lead for every delegated task leaves it idle when it could be handling other parts of the job. On coding tasks, removing the forced wait brings average completion time down, while quality, token usage, and cost stay similar.